**End-of-turn and commit reviews in the security-guidance plugin**

The end-of-turn review and the commit review are the two model-backed layers of the security-guidance plugin for Claude Code. The first examines the diff of Claude's changes when a turn finishes, and the second runs on `git commit` and `git push`. Both diff against git state, so both require the working directory to be a git repository. Outside a repository they skip silently. The plugin's third layer, the per-edit pattern check, has no such requirement and works in any directory.